A university lab manager named Farid gets new research assistants every term. He needs to add them to the lab's workspace in the Claude organization, check or change individual entries, and take people off when they graduate.

The Claude API's beta Organization endpoints manage workspace members on two paths. The first path covers the whole membership of a workspace:

```
GET  /v1/organizations/workspaces/{workspace_id}/members   List Workspace Members
POST /v1/organizations/workspaces/{workspace_id}/members   Create Workspace Member
```

The second path adds a user ID and addresses one person:

```
GET    /v1/organizations/workspaces/{workspace_id}/members/{user_id}   Get Workspace Member
POST   /v1/organizations/workspaces/{workspace_id}/members/{user_id}   Update Workspace Member
DELETE /v1/organizations/workspaces/{workspace_id}/members/{user_id}   Delete Workspace Member
```

Farid adds each new assistant with a `POST` to the first path and reviews the roster with `GET`. For a graduating student he sends `DELETE` to the second path. A `POST` creates a member when the path has no user ID and updates one when it does.